The competitive-brief skill in Anthropic's Marketing plugin treats a competitor's job postings as hiring signals. According to the skill, these postings reveal the competitor's strategic priorities and indicate its direction; the example it gives is hiring for a new product line or market. Job postings appear among the skill's primary sources, meaning material that comes directly from the competitor, and as an optional step in its research process.